A UX designer is styling a product health screen and wants a busy reader to spot trouble without studying each figure. Among its dashboard design principles, the metrics-review skill in Anthropic's product-management plugin recommends visual status indicators, which use color to show health at a glance. Each of three colors has a set meaning:

- Green marks a metric that is on track or improving.
- Yellow marks one that needs attention or is flat.
- Red marks one that is off track or declining.

Each definition pairs a status with a direction of movement. For the designer, this settles a case that is easy to get wrong: a flat metric falls under yellow. A declining retention figure would appear in red, and an improving activation rate in green.